**Two ways Claude supports trust in moderation**

Claude contributes to user trust in content moderation through consistency and through explanation. Its advanced reasoning capabilities let it interpret complex moderation guidelines and apply them uniformly, which lowers the risk of inconsistent or biased decisions. It can also write detailed, coherent justifications for its decisions, giving an application clear explanations to provide to users or regulators.